Verifying that Claude Code has authenticated with Asana comes after a consent step. The browser opens for Asana consent on the next use of the newly added `asana` MCP server, and the user needs to approve it there. The Asana plugin README says a working setup then shows `asana` with the status connected, and the way to see that status inside Claude Code is to run `/mcp`.